**I'm comparing Claude Opus 4.8 and Claude Sonnet 5 for an agent. How many tokens does the Claude API add on each just to enable tools?**

Claude Opus 4.8 has the smaller overhead. The automatically included tool use system prompt on Claude Opus 4.8 is 290 tokens with a `tool_choice` of `auto` or `none`, and 410 tokens with `any` or `tool`. Claude Sonnet 5 uses 354 tokens for `auto` or `none` and 474 tokens for `any` or `tool`. In each group, Claude Sonnet 5 adds 64 more tokens. These figures assume you provide at least one tool, and they exclude the tokens in tool definitions, `tool_use` blocks and `tool_result` blocks.